**Q: When does prompt caching on the Claude API actually speed up responses?**

It helps most when the cached prefix (the tools, system prompt, and prior messages that repeat from call to call) is large and many calls reuse it. The saving in time to first token grows with both, so it adds up on longer-horizon tasks with more turns.

A Claude Cookbook test from November 2, 2026 ran a two-turn conversation on Haiku 5.5 at low effort with a system prompt of about 146,000 tokens. The second turn resent the whole prompt and the first turn. Its answer began after 1.7s without caching and after 0.5s with caching, as the median of five runs, with 146,312 tokens read from cache. Latency changes with service conditions, so your timings may differ.